**Code review: key selection for a platform that offers ZDR on Claude**

The change under review comes from a product built on Claude. The company is an eligible platform with terms agreed with Anthropic, which is the condition for offering zero data retention (ZDR) on Covered Models to customers. It has Legacy ZDR and reaches Claude without a cloud platform. The Python helper below is the product's own code, not part of an Anthropic SDK.

```python
def key_for(customer):
    return SHARED_KEY
```

**Comment 1: one key, one workspace.** `SHARED_KEY` was created in a single workspace, so every customer's traffic lands there. Eligible customers need a separate workspace, set up in the Claude Console. Create an API key in each workspace and choose between them per Covered Model request:

```python
def key_for(customer):
    if customer.zdr_eligible:
        return ELIGIBLE_CUSTOMERS_KEY
    return ALL_OTHER_CUSTOMERS_KEY
```

A key scoped to the organization is the alternative. With it, each request carries a workspace ID header, and the same eligibility check selects the ID.

**Comment 2: identify the customer.** Routing alone is incomplete. Every request made on a customer's behalf must include that customer's user profile ID, whichever workspace it goes through, and eligible customers must be marked on their profiles.

**Comment 3: verify before customer traffic flows.** On the Data retention page, confirm that "All other customers" has 30-day retention and "Eligible customers" does not. Then send a test Covered Model request through both workspaces and read the `anthropic-workspace-id` response header, which shows the workspace that handled the request.